**For blood pressure Observations, `8480-6` is systolic and `8462-4` is diastolic, correct? What are the LOINC codes for the other basic vitals?**

Correct on both. The fhir-developer skill in Anthropic's Claude for Healthcare plugin lists five common LOINC codes for vital signs, and the two blood pressure codes match what you have:

| Code | Description |
|---|---|
| `8867-4` | Heart rate |
| `8480-6` | Systolic blood pressure |
| `8462-4` | Diastolic blood pressure |
| `8310-5` | Body temperature |
| `2708-6` | Oxygen saturation (SpO2) |

So the remaining three are `8867-4` for heart rate, `8310-5` for body temperature and `2708-6` for SpO2. LOINC is the coding system these codes belong to, and the skill gives its system URL as `http://loinc.org`.